**Q: Once `review-crew / people` is required, I expect Dependabot and fork PRs to be stuck, since the crew skips them. Is that so?**

Largely, yes. The pull request review crew in anthropics/claude-quickstarts skips Dependabot's pull requests and those from forks, so they never get the check from the crew, and the recount job, which counts approvals again, skips them too. They need an admin to merge, or a ruleset exception for those authors.

Forks have a loophole, though. With GitHub Actions as the check's source, a fork can pass it by putting a job of that name in a workflow in its own commits, unless your Actions settings hold the fork's runs for approval. The hard gate, in which `gate.yml` moves the check to your own GitHub App, stops that.